Chart queries in Claude Data are how each chart gets its numbers. Claude writes a query for the data a chart needs and runs it against the connected data source, such as a data warehouse or an app. Every chart displays its query, so a reader can see exactly what it counts, along with when its data was last refreshed. If the query isn't counting what the user meant, the user can tell Claude what to change.